**Reasoning lost when a conversation resumes under another organization**

Resuming a Claude Opus 5.6 conversation under an unrelated account (on the Claude API, a different organization) can cost the model its earlier reasoning without the API returning an error. That didn't happen on Claude Opus 5.5, whose reasoning isn't attached to any account. The remedy is to continue every conversation where it started. The cause is that the API drops Claude Opus 5.6 thinking blocks outside the producing account and accounts linked to it.